**Q: Is `agent_toolset_20260401` one tool or several? And if I use it in Claude Managed Agents, can I still add my own next to it?**

It is a tool type that stands for a whole set: the pre-built agent toolset of Claude Managed Agents (beta). A single entry in the agent's `tools` field lets the agent write code, read files, search the web and more:

```python
tools=[
    {"type": "agent_toolset_20260401"},
]
```

Adding your own is fine, because `tools` combines pre-built agent tools, MCP tools and custom tools in the same list. Note that the toolset runs under the `always_allow` permission policy unless you configure one.